Priya teaches epidemiology and asked Claude Science in Claude to simulate an outbreak and animate it. While preparing her lecture, she wants to stop at the week when cases peak and talk about it, instead of letting the whole thing run past.

The animation's own controls handle this. In the interactive viewer that opens beside her chat on a computer, Priya can play the animation to watch it change and pause it whenever she wants. To go straight to a particular moment, she drags the slider to that point in time.

She made the animation in a chat outside any project, since the new version of projects (beta) doesn't support animations. If she sends the chat or the result to her students, she first checks the file, because it includes the data it shows.